**I'd rather not write code to monitor Claude API spend. Are there off-the-shelf integrations?**

Several partner observability platforms offer ready-to-use integrations for Claude API usage and cost, providing dashboards, alerting and analytics with no custom code:

- **CloudZero** tracks and forecasts costs.
- **Datadog** provides LLM Observability with automatic tracing and monitoring.
- **Grafana Cloud** has an agentless integration with out-of-the-box dashboards and alerts.
- **Harness** is a FinOps platform for cloud and AI cost management.
- **Honeycomb** offers advanced querying and visualization through OpenTelemetry.
- **Tempo** attributes usage and cost to Jira work items.
- **Vantage** is a FinOps platform for LLM cost and usage observability.